A developer trying to reduce repetition or reproduce a run with OpenAI-style controls will see no effect once the code calls Claude through the OpenAI SDK compatibility layer. The layer disregards `frequency_penalty` and `presence_penalty`, along with `seed` and `logit_bias`, and asking for token probabilities with `logprobs` or `top_logprobs` is ignored too. Other fields carried over from OpenAI code are equally inert: `store`, `user`, `metadata`, `modalities`, `audio`, `prediction` and `service_tier`.